**Access Control in the Claude Code Agent CDK Stack**

Anthropic's riv2025-long-horizon-coding-agent-demo repository holds an autonomous agent system that builds full-stack applications from GitHub issues. It was built for the AWS re:Invent 2025 demo and is now archived, and its maintainers advise reviewing the IAM policies against your own threat model before deploying to any account with real workloads or data. Its AWS CDK stack, which deploys the Claude Code Agent as an ECS container, controls access through IAM roles and through the network.

*IAM roles.* The stack creates two roles. The Execution Role pulls images and writes logs. It carries the `AmazonECSTaskExecutionRolePolicy` and the permission `secretsmanager:GetSecretValue`; Secrets Manager is where the stack stores the Anthropic API key.

The Task Role holds the permissions of the container itself, in three groups. For logging it has `logs:CreateLogStream` and `logs:PutLogEvents`. For metrics it has `cloudwatch:PutMetricData`, scoped to the `ClaudeCodeAgent` namespace. For storage it has `elasticfilesystem:Client*`, scoped to the specific EFS file system, which is the agent's persistent file storage.

*Network.* The stack runs in the default VPC, which the infrastructure README calls the "simplest setup". EFS mount targets sit in private subnets. ECS tasks can reach the internet so that they can call the Anthropic API. A security group restricts EFS access to ECS tasks only.

EFS is therefore limited at both layers: the Task Role's file system permission names one file system, and the security group admits only the ECS tasks.